**Q: I run a platform team, and I'm curious how Bristol Myers Squibb got Claude Code to follow its in-house conventions. What did they do, and did it help?**

Bristol Myers Squibb (BMS) codified its design patterns and technical stack into Claude Code through two mechanisms: Skills and MCP integrations, the latter being how BMS connects Claude to its internal data sources. Anthropic's case study on BMS reports two results, more consistent output and faster developer onboarding. At the time of the case study, BMS was exploring how to extend the same model beyond developers, to help scientists, manufacturing teams and sales representatives ramp up faster and focus on higher-value work.